Three variables outrank all git configuration in Claude Code self-hosted runner lifecycle hooks: `GIT_ALLOW_PROTOCOL`, `GIT_SSH_COMMAND` and `GIT_ASKPASS`. To change them, set them in the runner's environment, where the runner keeps your values untouched. Settings delivered as `GIT_CONFIG_KEY_n` pairs are different, since a command in the hook can override them, both the runner's pairs and your own. On v2.1.280 or later (public beta, Team and Enterprise plans), the tool for that per-command override is a `git -c` option, such as `git -c core.hooksPath=/dev/null`.